**From first design choice to distribution of an MCP server**

Taking a Model Context Protocol (MCP) server from idea to distributable product involves picking a deployment model, settling on tool design patterns, scaffolding the code, adding authentication and packaging the result. Three skills designed to be composed with one another cover that span. Their names are `build-mcp-server`, `build-mcp-app` and `build-mcpb`, and all three come with MCP Server Dev, a plugin in the Claude plugin marketplace.